A Claude Managed Agents tool call that is waiting for approval can be allowed or denied from a terminal. The same connection shows the session live and lets you send it messages. Version 1.32.0 of the `ant` CLI introduced the command for this, `ant beta:sessions connect`. If you prefer the Claude Console's session viewer, add the `--web` flag, which serves that viewer locally and opens the session in it:

```
ant beta:sessions connect --web
```